A bookkeeper at a small firm that holds crypto assets has been told to "close the month" in TRES Finance, but she has no idea which export gives her what she needs. She types only her goal into Claude Code.

The tres-report-advisor skill, part of the TRES Finance plugin for Claude Code, is written for this case. It recommends the right TRES Finance report for a user's question. It triggers when someone asks which report to use, what report contains certain data, or how to get information out of TRES, and when someone compares two reports. It also triggers when a goal is described without any report name, such as "month-end close", "auditor needs proof", "tax filing" or "reconciliation". Its trigger phrases include "which report", "how do I export", "where can I find" and "what's the difference between".